The developer of a hiking trail journal adds a database column for the bearer token that came back from the Claude login, assuming it must be kept to know who the hiker is.

For Sign in with Claude, a Beta Service, the token endpoint answers like this:

```json
{
  "access_token": "EXAMPLE_ACCESS_TOKEN",
  "token_type": "Bearer",
  "expires_in": 3600,
  "id_token": "EXAMPLE_ID_TOKEN",
  "scope": "openid email"
}
```

Sign-in doesn't need `access_token`. The field that matters is `id_token`, a JSON Web Token (JWT) holding claims, which are facts about the user that Anthropic signs. The journal's back end must validate it before using any claim: verify the signature with a JWT library, then check `iss`, `aud`, `exp`, and `nonce`. Only after that does it read `sub` to find the hiker's account.